A startup founder has a report on his company's brand materials and three PDFs from an old agency. He wants them combined into rules that an AI can follow. Guideline Generation, a feature of Tribe AI's Brand Voice plugin for Claude Cowork, synthesizes materials into LLM-ready guidelines. These contain voice pillars, tone parameters, terminology standards that reflect real company language rather than aspirational copy, and a "We Are / We Are Not" framework that gives Claude a clear operating boundary. The command works without arguments, and it also accepts a plain description of the inputs to use:

```
/brand-voice:generate-guidelines
/brand-voice:generate-guidelines from the discovery report and these 3 PDFs
```

The second form fits the founder's case, where the discovery report is the output of `/brand-voice:discover-brand`.